**A conversation about capping spend in the default workspace**

Priya had been asked to control Claude API costs, and she brought her plan to Tom.

"Our service's responses carry an ID in the `anthropic-workspace-id` header," she said. "I suspect it is the default workspace, the one every organization has."

"You can test that," Tom said. "Pass the ID to the Get Workspace endpoint with an Admin API key. If the result has `"name": "Default"`, you're right."

She ran it, and it was. "So I cap its monthly spending. I go to `platform.claude.com/spending/spend-limits` in the Claude Console, select the workspace under **Workspace limits**, and click **Set limit** or **Adjust limit** by **Monthly spend limit**."

"That works for us. It wouldn't on Claude Platform on AWS or on Claude Models on Google Cloud (Anthropic managed), where the default workspace can't have a spend limit."

"And the cap covers everything in that workspace?"

"It might not. Some usage there might go uncounted or unstopped. That includes the Claude Console, playground for instance, and Claude Managed Agents sessions. It also includes Claude Code or Claude Desktop when a member signs in with a Claude Console account and uses the default workspace."

"What does cover those?"

"The organization's spend limit applies to all of them."

Priya asked whether she could get a warning at a chosen amount. Tom told her that email alerts are available if Anthropic bills the organization directly, as it did theirs. He pointed to **Email notifications** on the same Spend limits page, where she could click **Add notification** or **Edit**.